A chemistry-tutoring service is configured so that a declined Claude API request moves on to other models, a feature called fallback. A student's question still comes back with `stop_reason` set to `refusal`, and the developer suspects the configuration never took effect.

The response itself is where to look for the cause. The most common explanation is that fallback did run and every model declined. In that case the response is the refusal from the last model tried, and the `model` field names that last model. Reading `model` on the refusal is therefore a good first step.

Less common causes include a category that server-side fallback excludes, a fallback model that couldn't run, and a request sent without fallback. Once the cause is clear, the developer retries on another model in the service's own code, provided the refusal category allows it.